Some or all of a delete may already be done even though the Compliance API reported a failure. For projects and files in the new projects experience, a client in that position should handle the call like one that timed out and send it again. The response that signals this uncertain state is a 503 that has no `error.details.error_code`.